**Q: I'm new to Claude Managed Agents. If Claude runs at Anthropic and my sandbox is on my own server, how does a tool call actually get to my machine?**

Through a queue. In Claude Managed Agents (beta), an environment of type `self_hosted` behaves as a work queue, and you serve it with an environment worker, which is a process running on your own infrastructure. The flow goes like this:

1. You create a session that targets the `self_hosted` environment, and Anthropic places that session on the queue as a work item.
2. Your worker claims the item, then downloads the agent's skills and the session's memory stores.
3. Claude, running on Anthropic's side, requests tool calls. The worker executes each one locally and posts its result back.